**Q: If we move our Python app to Okta-based auth, do all our `messages.create` calls have to change?**

They stay as they are. With Workload Identity Federation (WIF), the Okta-specific part lives in how you construct the Anthropic Python client. Import `WorkloadIdentityCredentials` and pass an instance as `credentials`:

```python
import os
import anthropic
from anthropic import WorkloadIdentityCredentials

client = anthropic.Anthropic(
    credentials=WorkloadIdentityCredentials(
        identity_token_provider=fetch_okta_token,
        federation_rule_id=os.environ["ANTHROPIC_FEDERATION_RULE_ID"],
        organization_id=os.environ["ANTHROPIC_ORGANIZATION_ID"],
        service_account_id=os.environ["ANTHROPIC_SERVICE_ACCOUNT_ID"],
        workspace_id=os.environ.get("ANTHROPIC_WORKSPACE_ID"),
    ),
)

message = client.messages.create(
    model="claude-opus-5-6",
    max_tokens=1024,
    messages=[{"role": "user", "content": "Hello, Claude"}],
)
```

Here `fetch_okta_token` is a function you write that calls Okta's `/v1/token` endpoint and returns the Okta JWT as a string. Have it return a fresh token on every call, since the SDK invokes it each time the Anthropic access token approaches expiry.